**Q: With sandbox auto-allow on in Claude Code, does `rm` aimed at my home directory skip the safety check?**

That bypass was closed in Claude Code 2.1.116, released on April 20, 2026. Claude Code has a dangerous-path safety check for removal commands, and before that release sandbox auto-allow bypassed it. The security change in 2.1.116 meant that auto-allow no longer skipped the check for `rm` or `rmdir` commands targeting:

- `/`
- `$HOME`
- other critical system directories

If you use sandbox auto-allow, run `claude --version` and confirm that you have 2.1.116 or later.